A request that touches a credential vault in Claude Managed Agents, or that calls the messages, batches, files, skills, or models routes, isn't recorded in Cloud Audit Logs under default settings on Claude Models on Google Cloud (Anthropic managed). To start recording such calls, open the audit log settings of your Google Cloud project and turn on Data Access logs for the `claude.googleapis.com` service. Choose every Data Access log type rather than a subset, since the type differs from route to route.